**What `CLAUDE.md` should contain**

`CLAUDE.md`, loaded by Claude Code into every session, should hold only what Claude couldn't work out from the code. Four kinds of content qualify:

- The exact test, typecheck and lint commands, and how to run a single test file.
- Places where the code misleads, such as an old pattern that new code must not copy or a directory that looks unused but isn't.
- Decisions absent from the repo: the chosen error helper, how deploys work, what needs a migration review.
- Anything already corrected twice.

```markdown
# Commands
- Run one test file: pnpm vitest run path/to/file.test.ts
- Typecheck: pnpm tsc --noEmit
```